**Descript and Claude: a timeline from fixed workflows to Underlord**

Descript is a video editor that treats footage like a document: when a user changes the text, the video updates to match. Anthropic's customer case study traces how the company's use of Claude developed.

**Mid-2024: first integration.** Descript brought Claude into its structured AI workflows, features such as "Edit for clarity" and "Create clips." Each ran predetermined orchestration steps and called an LLM through an API inside a fixed pipeline. The case study says Claude excelled in this role at following the flow of content and at cutting compelling clips out of longer videos.

**The limits appear.** The workflows served their specific use cases but failed at the edges. "Edit for clarity" split a script into chunks, passed them to an LLM and applied the cuts in a batch. It could not restrict itself to a few paragraphs or place edits in a new composition while leaving the original alone. Rachel Bloch Mellon, Head of AI Engineering, said that "even with an open prompt box, it just wasn't going to work."

**Underlord launches.** Descript released Underlord, an AI agent powered by Claude that automates complex edits users would otherwise make by hand.

**January 2026: major updates.** Descript shipped a large set of Underlord updates, making Claude Sonnet 4.5 the default for self-serve users and Claude Opus 4.6 the model for enterprise customers.

**Opus 4.6 integration.** This was Descript's fastest model integration up to then: half a day passed between the model's release and the team understanding its strengths and weaknesses.

**At the time of the case study.** The team was focused on multi-turn success metrics, which assess how well Underlord performs over a whole collaborative editing session instead of a single query.